Checking the color space conversion formula is what the partner-built Zoom plugin's Windows Send Raw Video example (anthropics/knowledge-work-plugins) advises when injected frames display incorrect colors. The example traces the problem either to RGB and BGR channel order being mixed up, or to an incorrect conversion into YUV, the format in which custom frames are sent. Among the example's common issues, this one is listed as "Color Looks Wrong".